"Should I write this up as a design document with chapters?" asks a technical writer helping a team record the tricky translation decisions in their language migration. Anthropic's Claude Code Migration Kit answers no. Its gap inventory, which captures what the target language demands that the source language let developers keep in their heads, is one flat table. Implementers grep it before translating a file; it is not a document anyone reads top to bottom. Each site where the gap appears gets one row, and the row gives the file, the symbol, the source construct, the classification, the answer (the target translation), the evidence and the status. An implementer about to port a file can search the table and find both the decided translation and the evidence behind it.